**Q: For the repair shop fraud indicator in the desk_agent eval, I read it as covering flagged claims from any customer at that shop, not just this one. Is that right?**

Yes. Step 9.9 of the made-up Acme Insurance manual, used in the desk_agent eval in anthropics/claude-cookbooks, counts claims ledger rows for any policyholder at the shop named on the estimate. A row qualifies when it has SIU flag Y and a loss date in the 12 months ending on the current date of loss. The shop has to be the same one by its full name. As the manual puts it, "shops with similar names are different businesses", so a flagged claim at a shop with a near-identical name adds nothing.